A travel-booking company already defines its Claude agent with shell commands. Now a developer is wiring it into the website, and her first draft has the web server launch a command-line process each time a traveler sends a message.

Per-request work like this is the data plane of the Claude API: sessions and events, which are dynamic and occur on every task or turn. It belongs in application code and goes through the SDK. The `ant` CLI reaches the same API, but it is the better home for static resources such as agents and environments.

The typical SDK calls match her flow. `sessions.create()` starts a session for each task, such as one trip request. `events.stream()` streams the session's events so her code can react to tool calls, and `events.send()` sends events in. All three run inside the product itself.